Step 6 (Output) of the portfolio-rebalance-review skill, part of Anthropic's Claude for Financial Advisors plugin for Claude Cowork, sets how a client portfolio review gets written up. Claude is told to read `templates/drift-analysis.md` before it writes and to keep that template's section headings and line labels as written. Everything goes into a markdown file first. The file opens with the drift analysis, which compares the portfolio's allocation with its IPS targets or model portfolio, laid out in the template's structure, and the Executive Summary sits at the very top.